A mobile developer works in Claude Code's auto mode. Claude kept needing a chained command that builds the app and then runs a script, joined with `&&`. Auto mode blocked it, and the prompt that followed let her allow it only once, so she approved the same line again and again.

Updating removes that repetition. Claude Code 2.1.348, released December 15, 2026, improved the prompt shown after auto mode blocks a command: commands with pipes or `&&` can be allowed for the session, not just once.

On that version or later, when the prompt appears for her chained command, she can choose to allow it for the session. Allowing it a single time remains available for a command she expects to need only once. `claude --version` shows which version she has installed.